A working example helps when you implement your own self-hosted Claude Managed Agents (beta) worker instead of using a ready-made one, and the SDK workers' own code fills that role. Go developers can read `lib/environments` in anthropic-sdk-go. TypeScript developers can look at `src/lib/environments` in anthropic-sdk-typescript. In Python, the worker lives at `src/anthropic/lib/environments` in anthropic-sdk-python.